When a task handed to Claude in Slack is refused for spending reasons, the alert tells whether a limit or the available balance was responsible, and the blocked person can ask an admin for more right from Slack. Refusal is the designed outcome for over-limit work, with no quiet truncation partway through. Claude Tag, the beta Slack feature on Team and Enterprise plans, handles its spend limits this way.